To know which primary code an add-on code is paired with, detector D3 of the fraud-detection skill in Anthropic's anthropics/healthcare repository draws on a quarterly CMS release. That release is a zip file with a date suffix, `add-code-edits-medicare-effective-MMDDYYYY.zip`, found under `cms.gov/files/zip/`. Its fixed-width layout has to be preprocessed before the data is usable. The resulting table of add-on-to-primary pairs is named `aoc`.